**Q: Our backend is Java and runs on AWS. What does a minimal call to Claude through Bedrock's Messages API endpoint look like?**

Add `com.anthropic:anthropic-java:3.27.0` and `com.anthropic:anthropic-java-bedrock:3.27.0`, then plug `BedrockMantleBackend` into the client builder. That backend targets `bedrock-mantle`, the Amazon Bedrock endpoint that serves Claude through the Messages API. This example asks Claude Opus 5.5 for up to 1024 tokens:

```java
import com.anthropic.bedrock.backends.BedrockMantleBackend;
import com.anthropic.client.AnthropicClient;
import com.anthropic.client.okhttp.AnthropicOkHttpClient;
import com.anthropic.models.messages.Message;
import com.anthropic.models.messages.MessageCreateParams;

void main() {
    AnthropicClient client = AnthropicOkHttpClient.builder()
        .backend(BedrockMantleBackend.fromEnv())
        .build();

    Message message = client.messages().create(
        MessageCreateParams.builder()
            .model("anthropic.claude-opus-5-5")
            .maxTokens(1024)
            .addUserMessage("Hello, Claude")
            .build()
    );
}
```

No region appears in the code because `fromEnv()` finds it through the default AWS Region provider chain, which also consults your AWS config file and EC2 instance metadata.